Before fixing inconsistent responses from Claude, work out which part is drifting. If the shape changes between requests, with fields or bullet lists appearing in different arrangements, Claude needs to see what a finished answer looks like, and the remedy is constraining with examples: include a sample output in the prompt. If instead the answers must all come from one stable body of facts, as in a chatbot or knowledge base, Claude needs that fixed information to draw on, and the remedy is retrieval.